Anthropic's SDKs spell the Claude API's thinking-related fields differently by language. The API names, also used in the Python SDK, are `thinking`, `budget_tokens`, `output_config.effort` and `max_tokens`. The Java and PHP SDKs use `budgetTokens`, `outputConfig.effort` and `maxTokens`. The C# and Go SDKs use `Thinking`, `BudgetTokens`, `OutputConfig.Effort` and `MaxTokens`. In order, the four API fields select the thinking mode, set a manual extended-thinking budget, control thinking depth, and cap total output.